**Moving off `/v1/organizations/tunnels`**

Code that calls the Admin API paths under `/v1/organizations/tunnels` can keep running for the length of a migration window, but those paths have been superseded. Their successor in the Claude API for MCP (Model Context Protocol) tunnels lives at `/v1/tunnels` and is named the Tunnels API. A team that migrates has to send `anthropic-beta: mcp-tunnels-2026-06-22` with its requests, and it should know that this research preview can change with no deprecation period.